The self-serve IP allowlist in the Claude Console is a beta feature that Anthropic announced on November 5, 2026. An IP allowlist is a list of network addresses from which requests are accepted, and this feature lets an organization set up its own list. The setting appears on the Security page of the Claude Console. Anthropic's changelog entry files it under the Security department and lists two account types for it, Enterprise and API.